**Interrupt Helm after `cannot downgrade`?**

*The migration log for our old self-hosted Claude Managed Agents release shows `cannot downgrade`, and Helm is still waiting. Should I cancel it and push on to the sandbox chart?*

Do neither. On Kubernetes, wait for Helm to fail, skip the remaining redeploy steps, and restore a database backup. That message ends the redeploy, so the rollback continues by the restore method.

Docker Compose follows the same rule. If `docker compose up --build -d` fails and `docker compose logs` shows `cannot downgrade`, stop there and restore.

An old release that refuses the migrated database leaves it unchanged, so restoring is still possible. A restore loses everything written since the backup started.